**Allowing a tag key on chats and sessions**

Letting a project tag key apply to chats and sessions, or making it required on new ones, is not something code can do through the beta project tag endpoints of the Claude Admin API. The same holds for archiving and restoring keys or listed values and for moving a key between **Predefined values only** and **Any value**, and the API can't create projects or tag keys either. For the settings named here, an organization owner uses the tags page in claude.ai, found at https://claude.ai/admin-settings/tags.